Markdown to Word, the Claude marketplace plugin that converts Markdown into a .docx file or an EPUB book, is made by Pagespool. Its developer tier is Verified. In the marketplace, Verified plugins are the ones that come from developers whose identity Anthropic has verified.